An operations analyst named Dede uploads a spreadsheet-cleanup skill she found online. It installs in Claude with no banner or message, and she tells her team it has been "certified safe."

That overstates what happened. If her Enterprise organization has skill and plugin scanning on, a silent install is what a pass result looks like. Scanning checks uploaded or edited third-party skills and plugins and returns pass, warn, or fail. A pass says one narrow thing: the scan found no sign that the item was built to misuse the access it's given. It does not guarantee that the skill is safe in every respect. Dede should describe it as "passed the scan" and still weigh who made it. An admin can confirm the result in the "Inventory" or "Requests" tab under Organization settings > Plugins & skills.

Organizations using customer-managed encryption keys, zero data retention, or HIPAA configurations get no scan at all.